**We buy everything through our cloud vendor, and I was told Claude Fable 5 is only sold on Anthropic's own API. True?**

That's mistaken. The Claude API is one of seven platforms that carry Claude Fable 5:

- Claude API
- Amazon Bedrock
- Amazon Bedrock (bedrock-runtime)
- Claude Platform on AWS
- Claude Models on Google Cloud (Google managed)
- Claude Models on Google Cloud (Anthropic managed)
- Microsoft Foundry

So AWS has three entries, Google Cloud has two and Microsoft has one. Check the model ID for whichever you pick, since the two Amazon Bedrock entries use prefixed IDs. Also keep in mind that Claude Fable 5 is a legacy model and Claude Fable 5.2 is the current Fable model.